The Zoom Meeting SDK for React Native is built in four layers, as listed in the architecture notes of the partner-built Zoom plugin in the anthropics/knowledge-work-plugins repository:

1. JS API layer: `@zoom/meetingsdk-react-native`
2. Context/hook layer: `ZoomSDKProvider` and `useZoom`
3. Native module layer: `RNZoomSDK`, in Objective-C on iOS and Java on Android
4. Zoom native SDK layer: MobileRTC on iOS and ZoomSDK on Android

The last of these layers holds the native Meeting SDKs that the React Native package wraps.